Ten minutes is the longest Claude Code will wait, as of version 2.1.332, on one step that previously could wait forever. Once that period passes, the step times out rather than continuing indefinitely. Anthropic's changelog records this limit as a change in the 2.1.332 release, and it applies to `awsCredentialExport`.